# Decision Guide: Should a Slash Command Be Manual-Only?

This guide applies the advice of the plugin-dev plugin's Command Frontmatter Reference (in `anthropics/claude-plugins-official`) to one choice facing authors of Claude Code slash commands: whether to add `disable-model-invocation: true` to a command's YAML frontmatter, the optional metadata at the top of its file.

**Begin from the default.** Left at false, the field restricts nothing. Claude can invoke the command programmatically because it is available to the SlashCommand tool, and users can also run it themselves.

**Ask three questions.** Each matches a case in which the reference suggests the setting.

1. Does the command require user judgment? The example is `description: Approve deployment to production`.
2. Are its effects irreversible? The example of a destructive operation is `description: Delete all test data`.
3. Is it an interactive workflow that needs user input? The example is below.

```yaml
---
description: Walk through setup wizard
disable-model-invocation: true
---
```

**Weigh the cost.** The reference says to use the field sparingly because it limits Claude's autonomy. It also suggests considering whether a command that must always be manual should exist at all. An author who keeps the setting should document the reason in the command's comments.

**Fit the choice into the wider advice.** "Manual-only sparingly" is one of seven summary practices. The other six are to add frontmatter only when needed, always supply `argument-hint` when there are arguments, pick the most restrictive `allowed-tools` that works, choose `haiku` for speed and `opus` for complexity, write clear descriptions so commands are discoverable in `/help`, and verify by testing that the frontmatter works as expected.